**Q: I assumed any interrupted Claude Agent SDK run has to start over. Is that true across the board?**

It's true for two of the three approaches. Interrupting a single agent restarts the turn, and so does interrupting a run that uses subagents spawned by a lead agent.

A dynamic workflow, the script-driven approach executed by the Claude Code runtime, is resumable within the same session. When a workflow is relaunched after a stage fails, agents that already completed return cached results, so the retry mostly redoes the failed stage. The cost still rises with the retry. Keep the condition in mind: resumability applies within the same session. Dynamic workflows require Claude Code v2.1.154 or later, which the Python `claude-agent-sdk` bundles from 0.2.90.